A newly hired HR administrator at a regional hospital laundry service deals with hours worked, absences, pay and reports, all held in Paycor. He is looking through the Claude marketplace for something made for his kind of job.

HR administrators are the audience that the Paycor WISE Assistant plugin names. Its listing says that the plugin gives them "a faster, more intuitive way to work with HR, payroll, time, attendance, and reporting information." That description is the listing's own claim. The five areas it covers are HR, payroll, time, attendance, and reporting, which match the work on his desk.

The plugin works by connecting Claude to Paycor's workforce intelligence experience through WISE Assistant, Paycor's AI-powered assistant. He would add it with the listing's "Add to Claude" button and then ask about those areas in plain language.